Getting from new code to an opened pull request takes six steps in the workflow that Anthropic's `pr-review-toolkit` plugin recommends, and most steps pair a task with a review agent. Freshly written code goes to code-reviewer. After issues are fixed, silent-failure-hunter follows, provided error handling is involved. Newly added tests are checked by pr-test-analyzer and documentation by comment-analyzer. When review passes, code-simplifier polishes the code. Creating the PR comes last in this sequence from the PR Review Toolkit README.